**Q: Syntax for the journal-entry skill in Anthropic's finance plugin?**

The skill, in the anthropics/knowledge-work-plugins repository, gives its usage as:

```
/je <type> <period>
```

The `type` argument is the kind of journal entry and takes one of five values: `ap-accrual`, `fixed-assets`, `prepaid`, `payroll` or `revenue`. The `period` argument is the accounting period, written for example as `2024-12`, `2024-Q4` or `2024`, so a month, a quarter or a year. A payroll accrual for December 2024 would be requested like this:

```
/je payroll 2024-12
```

Whichever type you choose, the skill says qualified financial professionals should review the entry before posting.